To read, query or export a table of private-market data in Claude, a user relies on six tools from one connector. Reading is covered by `grasp_list_tables`, `grasp_get_table`, `grasp_get_table_rows` and `grasp_describe_table`. Querying is covered by `grasp_query_table`, and exporting by `grasp_export_table`. The connector that supplies this set is Grasp, which appears in the Claude marketplace.